**Q: There seem to be two ways to read Claude's replies on the Python client. Aren't `receive_messages()` and `receive_response()` just aliases?**

No, they differ in where they stop. Both belong to `ClaudeSDKClient`, the Python Agent SDK (`claude-agent-sdk`) class that keeps a conversation across exchanges, and both return an `AsyncIterator[Message]`. With `receive_messages()` you get all messages from Claude. With `receive_response()` the iteration ends once a `ResultMessage` arrives, and that `ResultMessage` is the last item you receive.

Inside an async function, reading one reply looks like this:

```python
async with ClaudeSDKClient() as client:
    await client.query("What's the capital of France?")
    async for message in client.receive_response():
        print(message)
```

Avoid leaving these loops with `break`, which can cause asyncio cleanup issues; let the iteration finish or track progress with a flag.